"The minutes themselves are a corporate record, not privileged" is the reason given for leaving one label off circulated board minutes. That label is the work-product header, a marking that identifies material as work product and is kept for items such as drafting notes and the review checklist. The instruction to omit it from the minutes as circulated is given to Claude in Step 5 of the board-minutes skill, in the corporate-legal plugin of Anthropic's anthropics/claude-for-legal repository.